`speed: "fast"` should not be carried over blindly to Claude Fable 5.2 or Claude Mythos 5.2. In Claude Managed Agents, delete it from the agent's `model` object when changing the agent's model. Elsewhere, look up the target model in the "Availability of fast mode" list. If the list doesn't show that model, take the setting out as well.